**Is code execution tied to Opus or to the first-party API?**

*I had the impression that the sandbox needs a top-tier model and direct Anthropic access. We use Microsoft Foundry (hosted on Anthropic) with Claude Haiku 4.5. Are we out of luck?*

You can use it. The code execution tool is available on every model through the Messages API on four platforms: the Claude API, Claude Platform on AWS, Claude Models on Google Cloud (Anthropic managed) and Microsoft Foundry (hosted on Anthropic).

Your model does have one limit. Claude Haiku 4.5 accepts all three current tool types, `code_execution_20250825`, `code_execution_20260120` and `code_execution_20260521`, but programmatic tool calling and REPL state persistence aren't available on it. The two newer types behave like `code_execution_20250825` there, which gives you Bash commands and file operations.